**Q: Claude Code stopped mid-task and showed `[Sensitive Information Leakage]`. Is that a bug or some kind of crash?**

It isn't a crash. You're in auto mode, the Claude Code mode that skips routine permission prompts and routes tool calls through a classifier instead. That label means the server-side classifier blocked the call and gave a broad policy as its reason. Five names signal this kind of denial:

- `[Destructive or Unwanted Actions]`
- `[Sensitive Information Leakage]`
- `[Unauthorized Access]`
- `[Undermining Oversight]`
- `[Unsanctioned Communication]`

Each one names a wide policy category. A different situation is a dim row reading `Not run · auto mode's check had no usable answer`, which means Claude Code blocked the call without any verdict from the classifier.